Structured outputs combined with `fallbacks` don't guarantee a retry. In server-side fallback, a Claude API beta, the API can accept a schema that it is unable to enforce on a fallback model. When that happens, neither that model nor any later entry gets an attempt, and the refusal is returned. Streaming brings a second caution. After a refusal partway through, unfinished JSON can appear ahead of the `fallback` block, so read the last `text` block.